Critical legal issues and risks in a contract may go unnoticed when Claude is asked to review it with no context about who it should act as. Telling Claude to take a particular position, General Counsel for example, helps it catch those problems and produce a fuller analysis. That claim comes from a reference answer used to grade responses in Anthropic's Claude Cookbook guide on retrieval augmented generation, published July 2, 2024 for older Claude 3-era models. The technique it describes is called role prompting.